**Claude Code keeps using the clean directory in a PowerShell window**

After a clean-configuration test in PowerShell, each new `claude` launch in that window continues to use the test directory instead of `~/.claude`. The test is started from an empty directory with these lines:

```powershell
$env:CLAUDE_CONFIG_DIR = "$HOME/claude-clean/config"
claude --setting-sources user
```

The first line assigns a variable that lasts until the PowerShell session ends or you remove it. To get Claude Code back to your usual configuration directory, clear `CLAUDE_CONFIG_DIR` before launching again:

```powershell
Remove-Item Env:CLAUDE_CONFIG_DIR
```